**Q: Our Claude Enterprise cost report marks a former colleague as `deleted: true`. We only removed her from the organization, so did her account get wiped?**

Not necessarily. In the legacy per-user cost report (`GET /v1/organizations/analytics/user_cost_report`), `actor.deleted` covers two cases: the account has been deleted, or the user is no longer a member of the organization or its associated organizations. The second case includes having a membership removed or being deprovisioned through your identity provider, which matches what you describe.

Either way, `actor.user_id` is still populated, so you can reconcile her spend against your own records. The report requires a Claude Enterprise plan and an API key with the `read:analytics` scope, and new integrations should use `GET /v1/organizations/analytics/cost` instead.